To get a context-and-agenda brief for every meeting scheduled next week, a Claude Cowork user can have Claude go through the calendar one event at a time and write one brief per meeting. The skill that does this is invoked as `/start`, and it comes from the Productivity plugin. If an admin controls plugins and Productivity hasn't been made available, a plain prompt can request week-ahead prep instead.